At the end of each season, a community theatre network has a stack of audience reviews to summarize. The developer's script sends them to Claude one by one and sits waiting on each reply, with a hand-built queue to remember its position.

Batch processing on the Claude API is built around a different flow, in which many requests are handed over together and the results are collected afterwards. It takes three steps:

1. Put the review requests into the batch request format.
2. Submit them to the batch API endpoints.
3. Poll for the results, meaning check back repeatedly until they are available.

The script becomes a submit stage followed by a polling stage, in place of the loop that waits on each review. The endpoints, the exact request format and the polling procedure are at `https://platform.claude.com/docs/en/build-with-claude/batch-processing.md`.